**Q: I can't find any action for closing an Amazon Redshift Data API session. I'm guessing there isn't one and it just expires?**

That's right. A session is a reusable connection identified by a `SessionId`, and it has no explicit close; you just stop using it. The `redshift-api` skill reference in Anthropic's claude-tag-plugins repository says it times out after `SessionKeepAliveSeconds` of inactivity, with a maximum of 24 hours. It also has a hard 24-hour lifetime, after which in-progress queries are killed.

Two more limits apply. A session runs one query at a time, so wait for the previous statement to finish before submitting the next with the same `SessionId`. A cluster or workgroup allows up to 500 sessions, and exceeding that returns `ActiveSessionsExceededException`.